A freelance web developer has a habit: after adding an extension to her terminal coding assistant, she types a reload command. A colleague tells her she can stop doing that, and she wants to know if he is right.

He is, from Claude Code 2.1.268 onward. Installing, enabling or disabling a plugin in the `/plugin` menu takes effect when the menu is closed, so `/reload-plugins` is no longer needed afterwards. She opens `/plugin`, makes the change and closes the menu.

When she works in VS Code instead, the same release covers her too. The Claude Code extension's Manage plugins dialog applies installs, enables, disables and uninstalls to open sessions without a restart, so the session she already has running picks up the change.